**`tool_changes` on a compaction block**

`tool_changes` is a field on a Claude API compaction block (beta, `compact-2026-09-04`, on models such as claude-opus-5-5) that records tool changes made by summarized `role: "system"` entries in `messages`. The block gets the field when the compaction request includes the `inline-tools-2026-09-15` beta header. Send the block back unmodified, with that header on every request that includes it, and the API applies the recorded changes each time. A block missing the field is accepted, but nothing is applied, so you must state the changes again.